After hearing that the Claude app on iPhone has a new appearance, a retired bus driver named Tobias spends ten minutes in the settings looking for a switch to enable it. He finds none and asks his granddaughter what he is missing.

He found no switch because the refreshed look for Claude for iOS has nothing to turn on. It has two requirements. The device must run iOS 26 or later, and the Claude app must be up to date. Tobias can check his iOS version and update the app, and that is all he has to do. If both conditions are met and the old design still appears, the gradual rollout may not have reached him yet. His chats, projects, and plan stay the same either way.